**Who is Impel, the company in Anthropic's customer case study? Are they a car maker?**

No, Impel sells software to the car business. It builds vertical AI solutions, meaning AI specialized for one industry, for automotive dealers and OEMs (original equipment manufacturers, the vehicle makers themselves). Its products include digital voice assistants that field calls coming into dealerships. Anthropic's case study, titled "How Impel is building an agent for every job with Claude," lists Impel under the automotive industry, gives its size as medium and its location as North America. The company has nearly 500 employees, and more than 150 of them are customer-facing reps who sell and support Impel's products.